Overnight, a mapping company wants a Claude coding agent to rewrite its tile-rendering pipeline. The job will run for hours and has a token budget in the millions. The team's current default model is Claude Opus 4.6.

The effort level built for this is `xhigh`. Effort controls how many tokens Claude spends, and `xhigh` provides extended capability for long-horizon work: agentic and coding tasks lasting over 30 minutes with token budgets in the millions.

The model has to change first. Claude 4.7 and later models support `xhigh`. Claude Opus 4.6 does not, and neither do Claude Sonnet 4.6 or Claude Mythos Preview. After moving to a model such as Claude Opus 4.7, the developer sets `output_config={"effort": "xhigh"}` on the Messages API request in Python.